**Saw `prefix_mismatch_behavior` mentioned in a code review. What does it control, and is there a catch?**

It applies to preserved thinking in the Claude API. On models with that feature, such as Claude Sonnet 5.6, a thinking block you send back fails the prefix check if `system`, `tools`, or an earlier message has changed. `prefix_mismatch_behavior` picks which of two outcomes follows: the request gets a 400 error, or the API drops the thinking blocks that failed. The catch is on the second path, because dropping thinking has a cost. If you choose it, the response's `input_transformations` field lists the thinking blocks the API dropped or let through. Only adding to the conversation avoids the mismatch in the first place.